A single `marketplace_updated` event is all that the Compliance API Activity Feed records when a plugin marketplace's default installation setting changes in a Claude Enterprise organization. No per-plugin events are written. This holds even though the change alters the organization-wide value of every plugin that inherits the marketplace's default, so the number of events does not reflect the number of affected plugins.